If a tab title arrives in Claude's context double-escaped, your application escaped it before the Claude API did. With the browser use tool, the API escapes backslashes and double quotes in titles at render time, so leave that step out when filling the `browser_state` content block, though shortening or removing suspicious titles is still useful. The same quoting and escaping covers the `url`, `path`, and `error` of download entries in the block's `state_changes`. Those three values are untrusted too, because they become text that Claude reads.